**Where a plugin's commands appear in its inventory**

A Claude Code plugin with two skills and one command is reported as having three skills when its components are inventoried. The reason is that commands are grouped with skills. An author looking for a command such as `format-all` in the output of the shell command `claude plugin details formatter` will find it listed under `Skills`, next to the skills `format-code` and `lint-fix`.